A museum's visitor chatbot builds each Claude API request in the order the developer, Ingrid, thought of things: the visitor's question first, then the tone instructions, then a long exhibit guide. She wants to stop paying full price for the instructions and guide, which never change.

Prompt caching in the Claude API does this, provided she rearranges the request. The API caches from the start of the request through a marked block, and reuses that text (the prefix) only when it is exactly the same as before. The layout has three steps:

1. Put the instructions and documents sent every time, here the tone instructions and exhibit guide, at the start of the request.
2. Add `"cache_control": {"type": "ephemeral"}` to the last block to cache, which is the exhibit guide.
3. Put anything that changes, such as the visitor's question, after the marker at the end.